Claude Opus 5.6 is absent from the fallback credit model list for Microsoft Foundry (hosted on Azure). The Opus entries there are Claude Opus 5.5 and Claude Opus 5. The Sonnet entries are Claude Sonnet 5.6 and Claude Sonnet 5.5, so a 5.6 version is listed for Sonnet but not for Opus. Fallback credit is a Messages API beta that reduces the cost of retrying a refused request on another model.